**Q: I just added Parallel Search to Claude and I'm staring at a blank box. What kind of thing should I ask it?**

The Parallel Search plugin's Claude marketplace listing offers three example prompts under "Try asking Parallel":

- "Find the original study behind the claim that it takes 66 days to form a habit. What did the researchers actually measure?"
- "Compare the free plans for Notion and Asana. How many guests does each allow? Cite both pricing pages."
- "Find the latest stable Python release. Quote the release date and link to the official announcement."

Each one asks for an answer tied to an original source: a study, two pricing pages or an official announcement.